**A deadline of roughly four minutes**

Roughly 4 minutes is the figure to compare with a tool's run time before letting Claude's code call that tool on the Claude Messages API. A report query that returns in 90 seconds fits inside the window, while a 15-minute data sync does not. The window is how long the code waits for the application's final `tool_result`, and a running result from async tools is not accepted in its place. The limit belongs to programmatic tool calling, and it covers each `tool_use` block whose `caller` names code execution.